Handing a user profile ID to the SDK is enough to get the `anthropic-user-profile-id` header onto a request for Claude Models on Google Cloud (Google managed), as long as you run the latest version of that platform's client and use its user profile argument. The header attributes the request to an end customer. A Ruby app builds the client with `Anthropic::VertexClient`, PHP with `Anthropic\Vertex\Client`, Rust with `vertex::Client`, Java with `VertexBackend`, Go with `vertex.WithGoogleAuth()`, and C# with `AnthropicVertexClient`. All of these correspond to `AnthropicVertex`.